A long-standing client household can return dozens of AI results and summaries from a meeting-intelligence tool like Zocks, and many of them restate nearly the same household and financial detail. To keep those copies out of a prep document, Claude is directed to go from the household's contacts to their past meetings to each meeting's results, and then to merge everything into a single current view. The `/pre-meeting` skill in Anthropic's Claude for Financial Advisors plugin names this procedure "fan out, then dedupe."